Marta runs communications for a small museum. She has a recorded curator talk full of "um"s and repeated takes, the sound is poor, and the final video needs on-screen text of the speech and the museum's look. She wants to know if one tool covers all of it.

Descript, a video and podcast editor offered as a plugin in the Claude marketplace, claims five capabilities in its listing. According to that listing, Descript can transcribe recordings, remove filler words and retakes, improve audio, add captions, and apply brand styles. Each of Marta's needs lines up with one of them: the "um"s are filler words, the repeated takes are retakes, and the museum's look falls under brand styles. Because Descript is directed from Claude, she describes there which of these changes she wants made to the talk.